A block entry for port 443 in one Bundle can stop a credential from being added to a different Bundle. The beta Claude Tag API (Claude Enterprise organizations only) rejects any overlapping host or wildcard, even when the block concerns only some paths or methods. If that isn't the cause, look at the form of the `allowed_hosts` values: no scheme, no port, no IP address, no dotless name, no bare `*`, no `*.` entry spanning unrelated owners (`*.com`, `*.github.io`), and no unreachable host such as one of Anthropic's.